During a load test of an interior-design mood-board generator, one job freezes after a long stretch of work. The tester presses Cancel three times, every request goes through without complaint, and yet the event log shows no sign of any cancellation.

The pattern matches a Claude Managed Agents session that has paused at its budget cap. At that point the session emits `session.status_idle`, and its primary thread emits `session.thread_status_idle`. The thread event shows up even in a single-agent session, which otherwise sees few thread status events. Both events carry a `stop_reason` to inspect.

The Cancel button sends `user.interrupt` to `POST /v1/sessions/{id}/events`. While the session is paused at its budget, that event is accepted but ignored, and it never appears among the session's events. An interface that waits for the interrupt to be echoed will wait indefinitely, so the button should be disabled during a budget pause.